**The version and compatibility comment**

For version compatibility, the marketplace guide in plugin-dev's command-development skill (anthropics/claude-plugins-official) recommends an HTML comment inside the Claude Code slash command file. It records four things: the command's version, the plugin version it requires, where breaking changes are documented, and a version history in which breaking releases are marked BREAKING.

```markdown
<!--
COMMAND VERSION: 2.1.0

COMPATIBILITY:
- Requires plugin version: >= 2.0.0
- Breaking changes from v1.x documented in MIGRATION.md

VERSION HISTORY:
- v2.1.0: Added --new-feature flag
- v2.0.0: BREAKING: Changed argument order
- v1.0.0: Initial release
-->
```